Viktor is a JavaScript developer who installed Claude Code globally with npm. One morning a message about updates appeared when he started it. He didn't read it closely, it never came back, and his version has stayed the same.

The likely cause is folder permissions. When an npm global install of Claude Code can't auto-update because the npm global directory isn't writable, Claude Code shows a notice at startup, and it shows that notice only once. Restarting won't bring it back.

The remedies are still within reach. Viktor runs this in his shell:

```bash
claude doctor
```

`claude doctor` prints read-only diagnostics without starting a session, and for an unwritable npm global directory it lists the available fixes.